In the response to a retried Claude API request, `usage` may show fewer `cache_creation_input_tokens` than a first cache write on that model would produce, with `cache_read_input_tokens` higher by an equal amount. When the retry follows a refusal and redeems the refusal's credit token, that shift of tokens from the creation field to the read field is how fallback credit is recorded. Fallback credit is a Claude Platform beta, enabled with the header `fallback-credit-2026-07-01`.